# Three Phases, Three Merge Questions: A Comparison

In the job-post-builder skill of Anthropic's Small Business plugin (GitHub repository anthropics/knowledge-work-plugins), Phases 3, 4 and 5 share one rule: a job post, interview guide or offer letter that Phase 2 turned up becomes the structural template for Claude's draft. Before writing, Claude is to ask a merge question, which lists the components that the skill's reference file has and the user's document lacks. The skill supplies one sample question for each phase.

| Phase | Document | Already present in the sample | Flagged as missing |
|---|---|---|---|
| 3 | Job post | Responsibilities section, requirements list | Opening hook; description of what success looks like in year one |
| 4 | Interview guide | Question bank, scoring rubric | Interview stage map; debrief guide |
| 5 | Offer letter | Compensation and position details | At-will employment clause; legal review disclaimer |

The gaps differ from phase to phase, but the shape of the question stays constant. Each sample opens by acknowledging what the document contains, names the missing parts, and ends by offering a choice between adding them and leaving the format alone. The Phase 4 wording shows the pattern:

> "Your existing guide has a question bank and scoring rubric, but I noticed it doesn't include an interview stage map or a debrief guide. Want me to add those, or keep it to your current structure?"

The samples for Phases 3 and 5 close on "your current format" where Phase 4 says "your current structure." The skill sums up the standard for all three as "Short, specific about what is missing, and easy to decline."